**Q: I got a `tool_use` block back and assumed Anthropic had already run my function. No result showed up. What am I meant to do?**

A client tool runs in your code. Take `name`, `id` and `input` from the block, run the matching tool, then send a new Messages API request with two more messages: an `assistant` message holding the response's `content` unchanged, and a `user` message with a `tool_result` for each `tool_use` block.

In Python, `client`, `tools`, `messages` and `response` come from the first request, and `run_tool` is your own function returning a string:

```python
results = [
    {"type": "tool_result", "tool_use_id": b.id, "content": run_tool(b.name, b.input)}
    for b in response.content
    if b.type == "tool_use"
]
messages.append({"role": "assistant", "content": response.content})
messages.append({"role": "user", "content": results})

continuation = client.messages.create(
    model="claude-opus-5-6", max_tokens=1024, tools=tools, messages=messages
)
```